A site reliability engineer is tracing where a credential went. He knows its Claude Code agent proxy profile, a reusable bundle of access policy, was deleted. The feed shows zero credentials removed and no record for the individual credential, so he suspects the credential still exists somewhere.

The `ccr_agent_proxy_profile_deleted` activity, returned by the Compliance API's `GET /v1/compliance/activities`, has a flag that explains the gap:

```json
{
  "type": "ccr_agent_proxy_profile_deleted",
  "deleted_credential_count": 0,
  "deleted_credentials_unknown": true
}
```

When `deleted_credentials_unknown` is true, the number could not be determined. The count is 0 and no per-credential deletion activities were emitted, even though the deletion may have destroyed credentials. The missing records therefore prove nothing about whether the credential survived. `deleted_destinations_unknown` and `deleted_rules_unknown` have the same semantics for the profile's destinations and rules.